**We pay for Microsoft 365, so every machine should run Claude for Excel, right? A few older PCs won't load it.**

A subscription alone isn't enough, since the build matters too. The Claude for Excel add-in requires SharedRuntime support from Excel, and it does not run on older Microsoft 365 Excel builds that fall below the SharedRuntime threshold. Check the build number on those PCs. On Windows with a Microsoft 365 subscription, the add-in runs on build 16.0.13127.20296 or later. On Mac, it needs Excel version 16.46 or later, build 21011600 or later, plus macOS 13.3 or later. Excel on the web is also supported.